Plugins that come from a Git-synchronized marketplace are updated through their repository, not by API upload. Separately, a new version must keep the plugin's identity: the manifest's `name` has to equal the `name` of the plugin it is added to. When a version upload to the Claude Enterprise Plugins API breaks either rule, the response is a `400`. Check the marketplace and the manifest `name` first, then either change the repository or correct the name.